**Plan for thinking before the refusal happens**

Keeping both reasoning and fallback credit on a retry takes preparation in the original request. Say Claude Fable 5 declines a request that never set `thinking`, and you resend it to `claude-opus-4-8` with a credit token. Left as is, Claude Opus 4.8 runs without thinking. Add the field now and the token's match fails. The way around both outcomes is to send `thinking: {"type": "adaptive"}` from the first request onward.